**QA signed off on a plugin build we uploaded last week but never released. How do we push it live to Claude Enterprise members, and how long until they get it?**

Call `POST /v1/organizations/plugins/{plugin_id}` in the Claude Enterprise Plugins API, using an Enterprise Admin API key with the `write:plugins` scope. This endpoint picks the served version, meaning the version members actually receive. Naming a newer version that was stored without being served promotes it, and naming an earlier one rolls back.

There is no propagation wait: members are on the chosen version before the response comes back. No new version is created, and the response is the plugin object. The endpoint applies to organization-owned plugins only, so a plugin that a member owns returns `403`. Be aware that a successful call also pins the plugin to that version.